**`ANTHROPIC_GOOGLE_CLOUD_PROJECT`**

`ANTHROPIC_GOOGLE_CLOUD_PROJECT` is the environment variable from which the `AnthropicGoogleCloud` Python client reads its project ID when calling Claude Models on Google Cloud (Anthropic managed). The project set in gcloud can be a different one, so the variable is the thing to check. Print it in the terminal that runs your script:

```bash
echo "$ANTHROPIC_GOOGLE_CLOUD_PROJECT"
```

If the client reports a missing workspace ID, set both this variable and `ANTHROPIC_GOOGLE_CLOUD_WORKSPACE_ID` again in that terminal.